Five agents share the prefix `sc-`: `sc-pos-developer`, `sc-salesforce-manager`, `sc-store-designer`, `sc-theme-developer` and `sc-theme-reviewer`. Three slash commands use it too, namely `/sc-auth`, `/sc-publish` and `/sc-theme-review`. Six skills begin with `storeconnect-` instead: `storeconnect-apex-integration`, `storeconnect-components`, `storeconnect-controllers`, `storeconnect-debug-performance`, `storeconnect-forms` and `storeconnect-liquid`. These fourteen names appear on the Claude marketplace page for one plugin, StoreConnect Agent Skills.